**Activation fails on a region mismatch**

Activating an Amazon S3 bucket for Enterprise Frontier Safeguards customer-owned storage, a beta feature, fails when the bucket sits in a different AWS region from the one supplied at registration. Before sending the Admin API registration request, confirm the bucket's region and check that it is among those Anthropic supports. The field that holds it is `region`, inside the `provider_config` object that identifies the bucket.